**Where do I tell Claude to act like a legal expert when it summarizes a lease?**

Put the role in the `system` parameter of `client.messages.create`. The Claude Cookbook summarization guide does this in Python for legal documents such as a sublease agreement:

```python
response = client.messages.create(
    model="claude-sonnet-5-5",
    max_tokens=8192,
    system="You are a legal analyst known for highly accurate and detailed summaries of legal documents.",
    messages=[{"role": "user", "content": prompt}],
    stop_sequences=["</summary>"],
)
```

The role sentence lives in `system`, while the summarization instruction and the document text travel in the user message as `prompt`. The guide uses the same system text for both its basic summarizer and its multi-shot version, which adds example summaries to the prompt.